**Q: Our convention is one fixed key name per service, with new versions whenever we change algorithms. Does that work for taking Claude's key from RSA to AES?**

It doesn't. If an RSA key in Azure Key Vault already serves as your Claude customer-managed encryption key (CMEK), don't add an AES version to it. Moving an existing key to AES isn't currently supported.

Your naming convention is exactly how that mistake happens. Running `az keyvault key create` with a `--name` that already belongs to a key adds a new version to that key instead of making a separate one. Whenever you create a new key for Claude CMEK, pick a name that no other key in the vault uses.